Finding inaccurate formulas, errors and common mistakes in a spreadsheet can mean looking at just a selected range, at one sheet, or at the whole model. At the widest scope, the review extends to financial-model integrity checks such as BS balance. Within the Statement Auditor plugin, listed in the Claude marketplace, the component that performs this spreadsheet audit is audit-xls.